A cut-off answer differs from an incorrect answer, and an eval of a Claude app keeps the two apart. When a response reaches `max_tokens`, the `/claude-api build-eval` report tallies the row but excludes it from the averages. The runner signals this on the `results.jsonl` row, which also holds `prompt_id`, the complete `prompt`, `tags`, `stop_reason` and `grade`. The signal is the `status` field, set to `truncated` for a clipped response and to `ok` for the rest.